A routine status check at a warehouse-training app shows that one client's approval is gone. The app calls Claude on Amazon Bedrock with that client's project named in every request, and the developer's first instinct is to disable the enrollment right away and update the code later.

The order should be reversed. When an end customer leaves Enterprise Frontier Safeguards (EFS) or loses approval, the platform first sends their requests without a project and then repeats the enrollment command with `--opt-in disabled`:

```bash
aws bedrock put-trusted-access-program-project-enrollment \
  --program-identifier anthropic-efs \
  --project-identifier "$PROJECT_ID" \
  --opt-in disabled \
  --region us-east-1
```

Afterward, requests that still name the project can fail with a 400 error. The change also moves the data: EFS keeps retained prompts and responses in customer-controlled storage, and without it Amazon stores and reviews the end customer's retained requests.